A parliamentary-debate search tool packs transcripts into each request using a rule written years ago: a million tokens is about 750,000 words. After a move to Claude Opus 5.6, the packed requests turn out larger in tokens than the rule predicted.

The rule belongs to an older tokenizer, the component that splits text into tokens. On the current tokenizer, introduced with Claude Opus 4.7, 1M tokens holds roughly 555k words, or about 2.5M Unicode characters. Models before it fit about 750k words in 1M tokens.

Claude Opus 5.6 has a 1M-token context window, so the packing rule should use the 555k-word figure. A 600,000-word bundle that passed the old check is over the new estimate and needs splitting. Both figures are approximations.